`limited` is one of the `networking` choices for a Claude Managed Agents environment, and it is the only one that restricts the `web_search` and `web_fetch` tools. Under any other `networking` choice, the environment's networking setting places no restriction on those two tools of `agent_toolset_20260401`. They can be disabled in the toolset's `configs` with `enabled: false`.